**The `description` and instructions: starting a custom skill**

A custom skill's `description` can begin as a single sentence. To start a skill for Claude, write down the task in one sentence, then write what a good result looks like. The sentence becomes the `description`, which Claude reads to decide when the skill applies, and the rest becomes the instructions in `SKILL.md`. If you would rather have Claude draft the skill with you, ask it to use the skill-creator skill, then edit what it produces.